DeleteSession and ArchiveSession give a session in the Claude Managed Agents beta two separate exits, while an agent has only ArchiveAgent:

```
DELETE /v1/sessions/{session_id}            DeleteSession
POST   /v1/sessions/{session_id}/archive    ArchiveSession
POST   /v1/agents/{agent_id}/archive        ArchiveAgent
```

No delete operation exists for agents, and archiving one is permanent. The SDKs mirror this: in Python and TypeScript, `client.beta.sessions` has both `delete` and `archive`, whereas `client.beta.agents` has `archive` alone.